A game studio's operations dashboard flags any Slack assistant configuration that changed overnight by comparing modification timestamps. After a nightly sync was added, one credential showed up as modified every morning, although nobody had rotated it. Everything else stayed quiet.

The Claude Tag API, the beta API with which Claude Enterprise organizations manage Claude Tag in Slack, explains both observations. A request that alters nothing writes nothing, so resending unchanged values is a no-op. The exception is a request that carries a credential's secret. Such a request always moves that credential's `updated_at` (`updatedAt` in the Java and PHP SDKs, `UpdatedAt` in C# and Go), even when the secret is the same as before.

To quiet the dashboard, the sync should send the secret only when it intends to replace it. Otherwise, a newer `updated_at` on that credential is no evidence of a different value.